# How to write a scripted video prompt with the QuickDesign skill

QuickDesign's command-line tool generates AI videos, and its Claude Code skill (the quickdesign plugin in the anthropics/claude-plugins-community GitHub repository) includes a reference file, `script-and-duration.md`, on prompts that contain speech. These steps apply when the user supplies a script, meaning TTS-style (text-to-speech) narration text, and the `--generate-audio` flag is on.

**1. Start from the template.**

```
@Image1 in the same setting. Standing at the kitchen counter.
The person says: "<full script verbatim>".
No music score. No subtitles or on-screen text.
Vertical 9:16 format.
```

`@Image1` stands for the reference image and is followed by a description of the setting. The last two lines exclude music, subtitles and on-screen text, and set the vertical frame.

**2. Insert the script word for word.** It goes inside the quotation marks as quoted speech, and the camera, lighting and framing context stays around the quote. The skill's reason is that Seedance, Kling and Veo3 with native audio generate dialogue matching the quoted speech in the prompt. A paraphrase such as "speaking enthusiastically" produces ambient sounds or wrong content.

**3. Choose the speaker phrase.** Keep `The person says: "..."` by default. Change it to `She says: "..."` or `He says: "..."` only if the reference image or the user's brief makes the gender unambiguous, as with "woman in glasses" or "my female avatar". Filenames and first-name guesses do not count. Because reference images come from users and could be male, female, neutral or non-human, the skill calls a hardcoded `He says` a real bug when the reference is a woman.

**4. Handle silent clips separately.** For a pure action prompt with no spoken content, stripping the text is fine, but the skill tells Claude to check first.